**What should our CI pipeline authenticate with to manage Claude Managed Agents in Terraform? I was going to grant `org:admin` to be safe.**

Skip `org:admin` here. On the Claude API, the Anthropic Terraform provider's Managed Agents resources, such as `anthropic_beta_agent` (a beta API type) and `anthropic_skill`, accept these credentials:

- A federation profile whose rule has the `workspace:developer` scope. No other scope works.
- A login with the default scopes. Signing in with `--scope org:admin` replaces those defaults rather than adding to them.
- A workspace-scoped Developer API key.

An Admin API key isn't accepted for these resources. If CI uses federation, give its rule `workspace:developer`. A login also acts with its owner's role, so changing agents that way needs at least a developer role.